Two vendor keys, both free, are among the things to gather first: one from the National Park Service, which emails it instantly, and one for the Windy Point Forecast API's free tier. The machine needs Node 20 or later, `jq`, and the `ant` CLI 2.0 or later (`brew install anthropics/tap/ant`). Authentication comes from running `ant auth login` once or from a platform.claude.com API key, for an organization with Managed Agents access. These are the prerequisites of Anthropic's road trip planner quickstart.